**Q: Which channels does the best-practices guidance in the Knock plugin for Claude cover?**

Five channels: email, push, SMS, in-app and chat. The guidance comes from the knock-notification-best-practices skill, one of the seven skills in the Knock plugin on the Claude plugin marketplace. That skill provides guidelines for effective notification systems across all five channels, and it addresses three parts of the work, namely designing the system, writing the notifications and implementing them. The marketplace listing calls these guidelines "comprehensive."